A travel-booking team moved its self-hosted Managed Agents server to a new network segment. Since then, the mail lines in the server log mention a timeout, and the team worries about missing emails from risk detection, the feature that reviews agent sessions and reports new high-risk ones.

Three pieces of text in mail errors share one fix: `i/o timeout`, `connection refused`, and `lookup`. For any of them, check that `mail.host` and `mail.port` hold the right values. Then confirm that the Managed Agents server can reach that host and port directly. For this team the values are unchanged, so the direct path from the new segment is the thing to test. Mail errors like these also appear in the output of the `check-mail` command. Restart the server after the fix.